**`WithOptions` and `OpenTelemetryRequest` in the Anthropic C# SDK**

`WithOptions` derives a client with changed options from an existing `AnthropicClient`, and for OpenTelemetry tracing it is the way to set `OpenTelemetryRequest`. Putting a `ConversationId` in that option attaches a conversation ID to the traced Claude API calls of one conversation. Those calls are then made through the derived client.

```csharp
var conversation = client.WithOptions(options => options with
{
    OpenTelemetryRequest = new() { ConversationId = "conv_42" },
});
var message = await conversation.Messages.Create(parameters);
```